**Twenty-three customers, ten IDs per call: batching External Storage lookups**

A platform using Enterprise Frontier Safeguards (EFS) has 23 customers that hold their own buckets, and it wants the ID of every bucket they have registered. The Claude Admin API names these buckets External Storage and lists them at `GET /v1/organizations/external_storage`. Its `user_profile_ids[]` filter accepts up to 10 IDs, so 23 customers need three batches: 10, 10 and 3.

In the Python SDK the method lives under `client.beta`, and the client needs an Admin API credential. The function below takes the platform's own list of user profile IDs, which look like `uprof_011CZkZCu8hGbp5mYRQgUmz9`:

```python
client = anthropic.Anthropic()

def print_bucket_ids(profile_ids):
    for start in range(0, len(profile_ids), 10):
        storages = client.beta.organization.external_storage.list(
            user_profile_ids=profile_ids[start:start + 10],
        )
        for storage in storages:
            print(storage.id)
```

The value returned by `list` is iterable, and `storage.id` gives each bucket's ID.

Blank values in the input list deserve attention. An empty entry in the filter is meaningful: it matches storage held by the platform's own organization. A customer record with a missing ID would therefore pull the platform's storage into the output, so blanks are removed unless that storage is wanted.

The user profile ID also appears on the AWS side of an Amazon S3 setup. The commands in the Create in AWS step of the **Connect storage** dialog box carry the customer's user profile ID, along with the platform's organization ID, without manual editing.

A port of this script changes the filter's spelling. TypeScript and Ruby keep Python's `user_profile_ids`, Rust calls `.user_profile_ids()`, and Java calls `.addUserProfileId()`. PHP writes `userProfileIDs`, Go writes `UserProfileIDs`, C# writes `UserProfileIds`, and the CLI flag is `--user-profile-id`.